**Getting an MCP server's question answered before a Claude Code call times out**

When a non-interactive Claude Code run reports `The server asked the user a question, and no answer came before the time limit`, something must reply to the server's elicitation, which is its request for input during a tool call. You can be that responder by switching to an interactive session and filling in the server's dialog. For an automated reply, configure an `Elicitation` hook. In a TypeScript Agent SDK application, check that `onElicitation` returns within the limit.